Who can authorize an emergency action, how quickly, and on what evidence are three questions to answer before an incident begins. They apply to production patches and to containment steps like blocking a network path, rotating a credential or taking a service offline. Rehearsing the authorization path keeps responders from improvising it in the middle of an incident. This advice comes from Anthropic's Zero Trust for AI agents guide, which regards slow approval as a security risk in its own right and gives a two-week change-approval cycle for production patches as its example.